**Six steps for stopping an agent**

The stop sequence for a running Claude Managed Agents (beta) agent:

1. Send `user.interrupt` by itself.
2. For a scheduled agent, pause the deployment, or archive it to end the schedule permanently.
3. Rotate any key that might be exposed, at its issuing service.
4. If workflow runs are open, send a `user.message` asking the agent to stop them, since an interrupt ends no run.
5. Wait for `idle`; a running session cannot be archived or deleted.
6. Archive the session to keep its history, and delete it once the history is not needed.